Missing values, outliers, nonadherence and loss to follow-up all need a stated approach when a protocol plans the analysis of a secondary endpoint. For missing data, an example of what to give is the imputation technique, if one is used, together with the reasons for the choice. Section 9.4.3, Analysis of the Secondary Endpoint(s), makes this request in the FDA clinical protocol template found in anthropics/healthcare, under Anthropic's clinical-trial-protocol skill.